`ListAutoPaging()`, `autoPager()`, `Paginate()`, `pagingEachItem()`, and `auto_paging_each` are the auto-pagination methods of the Claude Go, Java, C#, PHP, and Ruby SDKs. Each follows the `next_page` cursor forward for the caller. Applied to the beta Sessions API, they walk through every session:

```
Go:   client.Beta.Sessions.ListAutoPaging()
Java: client.beta().sessions().list().autoPager()
C#:   (await client.Beta.Sessions.List()).Paginate()
PHP:  $client->beta->sessions->list()->pagingEachItem()
Ruby: client.beta.sessions.list.auto_paging_each
```